Twenty to fifty developers (20-50) who already use AI-assisted tools is the pilot group Anthropic recommends for beginning an agentic coding rollout. Before access widens, these developers check the technology against the codebase, find useful workflows, build up internal expertise and record failures as well as successes. Anthropic calls them super users in its article "How to scale agentic coding across your engineering organization."